Redacting a memory version on Claude Platform on AWS (`POST /v1/memory_stores/{id}/memory_versions/{id}/redact`) is not treated as a delete by AWS IAM, and neither is removing one memory with `DELETE /v1/memory_stores/{id}/memories/{id}`. A deny on `aws-external-anthropic:Delete*` blocks neither call, since `DeleteMemoryStore` is not the action checked. Adding a memory with `POST /v1/memory_stores/{id}/memories` similarly survives a deny on `Create*`. These three calls, along with updating a memory through `POST /v1/memory_stores/{id}/memories/{id}`, all require `UpdateMemoryStore`.